`zoom_events_ticket_types:write` is a Zoom classic OAuth scope described as "View and manage event ticket types" in the classic scopes reference of the Zoom plugin, part of Anthropic's knowledge-work-plugins repository. Five Zoom Events APIs are associated with it: Create an event ticket type, Update ticket type for an event, Delete a ticket type, Update registration questions for an event, and Update registration questions for ticket type.